**After `pause_turn`, how many web searches does Claude have left?**

*`max_uses` is 6 on the Messages API. Claude ran 4 direct searches, the response paused, and I'm about to resume.*

Two. A request that resumes after `pause_turn` continues the same turn, and `max_uses` on the web search tool is counted per turn, so the four earlier searches still count. The same carry-over applies when a request's last message contains only `tool_result` blocks, since that also continues the turn.

The count works differently if Claude ran those earlier searches from code execution through dynamic filtering, the result-filtering feature of `web_search_20260209` and later. Such searches from earlier requests in the turn don't count against the limit. Also, resuming with a resumption token (Resumable Messages, in beta) applies `max_uses` to each request instead.